**`max_workflow_runs_error` (Claude Managed Agents, beta)**

`max_workflow_runs_error` is a workflow run error type in Claude Managed Agents that means no run was created. The cause is that the session had already reached its limit of open workflow runs, where an open run is one that has not ended. Only the `workflow_run.error` event carries this type, so it is not found in the `result.error` of a `workflow_run.status_ended` event.